When report cards are due, a teacher-tools app starts agent sessions for hundreds of classrooms within minutes. Some calls are refused, and the developer has patched in a fixed five-second sleep, a number that was simply guessed.

The refusals are HTTP 429 responses with `error.type` set to `rate_limit_error`. On Claude Managed Agents (beta) endpoints, this means too many requests were sent. Guessing the wait is unnecessary, because the rate limit headers indicate retry timing. The app should check them and schedule its next attempt accordingly.

These endpoints have per-organization requests-per-minute limits, which are separate from the Messages API token limits. A 429 should also be handled apart from a 529 `overloaded_error`. The first concerns how many requests were sent, and the second says the service is temporarily overloaded and calls for a retry with backoff.